**`kind()` vs `error_code()` on a Claude API error in Rust: what's the difference, and when do I reach for each?**

They work at two levels of detail. Both are methods on the error held by `CallError::Api` in Anthropic's Rust SDK, which is in beta. `error.kind()` returns an `ApiErrorKind`, the broad class of the failure, for example `ApiErrorKind::RateLimit`. `error.error_code()` goes further and identifies one specific failure, for example `anthropic::error::ErrorCode::EnforcedSpendLimitReached`. Use the kind when a whole category gets the same handling, and the code when one particular failure needs its own branch. Neither requires reading the message text, which you should never match on.

```rust
use anthropic::{ApiErrorKind, CallError};

match client.messages().create(params).await {
    Ok(message) => println!("{}", message.text()),
    Err(CallError::Api(error))
        if error.error_code() == Some(&anthropic::error::ErrorCode::EnforcedSpendLimitReached) =>
    {
        eprintln!("Spend limit reached: {error}");
    }
    Err(CallError::Api(error)) if error.kind() == ApiErrorKind::RateLimit => {
        eprintln!("Rate limited: {error}");
    }
    Err(error) => return Err(error.into()),
}
```